An admin panel for a translation agency sends `null` for every form field left blank. After one save, an agent's carefully set delegation options had reverted to defaults.

The cause lies in how Claude Managed Agents (beta) handles `agents.update()`. When the agent already has a `multiagent` block of type `multiagent_20261001` and the update sends that same type, the update is merged into the stored block level by level. An omitted key keeps its stored value. A key sent as `null` goes back to its default, and so does every key inside it. Every object sent needs its `type`.

The panel should drop blank fields and send only what changes. This block touches `workflows` and leaves other stored keys alone:

```json
{
  "multiagent": {
    "type": "multiagent_20261001",
    "workflows": {"type": "disabled"}
  }
}
```

Merging applies only when the type is unchanged; a different type replaces the whole block.